**Q: When I submit my StockPilot work, the subagent question for cycle 3 is a choice between callable_agents and spawn_subagent, right? I did neither.**

The choice is wider than those two. The submit-solution skill, the instruction file in the GitHub repository anthropics/cwc-workshops that has Claude help StockPilot workshop attendees submit, lists four options for the cycle 3 subagent approach: callable_agents, spawn_subagent, inline, or something else. An attendee who took none of the three named routes answers with the last option. The same list appears in the pull request body template, where the open option is written as "other":

```markdown
- Subagent approach: <callable_agents | spawn_subagent | inline | other>
```

The chosen approach also goes into the commit message, along with the eval score.